**Get Service Account: example values**

Get Service Account, the Claude API's beta endpoint for retrieving a service account by ID, shows three notable values in its example response. The `type` field is `"service_account"`, the `organization_role` field is `"admin"`, and the `name` field is `"ci-deploy-bot"`. This excerpt of the example body contains those three fields:

```json
{
  "name": "ci-deploy-bot",
  "organization_role": "admin",
  "type": "service_account"
}
```

A service account is a named non-human identity within the caller's organization.